The desk lamp that Omar, a graduate student, had Claude Duet order arrived with a cracked base. Since his assistant placed the order and paid for it, he isn't sure whether to ask the assistant, the wallet company or the seller for his money back.

The seller is the right contact. When Claude Duet pays with Shop Pay, Shopify's wallet, the store that sold the item handles refunds, returns, and problems with the order. Omar should get in touch with that store directly about the broken lamp.

Other issues go elsewhere: questions about his Shop Pay account or a charge belong with Shop support, and problems with Claude Duet itself are reported in the Claude Duet chat. Claude Duet is a research preview for Pro and Max plans in the US, and it's the only place Shop Pay is available for now.